**Q: I enabled OpenTelemetry for Claude Code and expected it to warn me about unusual activity. Where do I turn on the alerts?**

Claude Code has no such setting, because it emits the raw event stream only. Anomaly detection, baselining, correlation across sessions, and alerting have to be set up in your SIEM (Security Information and Event Management platform) or your observability backend.

What Claude Code supplies is the data for those rules. For example, `tool_decision` shows whether a tool call was allowed or denied, `auth` records `/login` and `/logout` commands, and `plugin_installed` records plugin installs and their source. Send the events to your backend and define the thresholds, baselines, and alerts there.